# Review comments on a draft runbook for EFS through a vendor

An administrator drafted this runbook for Enterprise Frontier Safeguards (EFS, in beta) on the Claude requests that the company sends through a coding assistant vendor that supports EFS:

> 1. Reuse the link that the vendor sent last week.
> 2. Sign in and open the EFS form.
> 3. After approval, click through setup and adjust the answers later.
> 4. Add our bucket in the Claude Console.

**Line 1.** A vendor's link to Anthropic's Verification Portal is good for about an hour. Request a new one when the applicant is ready to begin.

**Line 2.** A step is missing. After signing in to the company's organization, click **Link profile**, which ties the organization to your user profile at the vendor. Then open **Enterprise Frontier Safeguards** from the programs on offer and start the application. Should the form ask how you're applying, choose **From a platform's link**. A company with no organization creates one and selects **Company or organization**.

**Line 3.** Several setup choices can't be reversed by the company on its own, including linking another of its organizations, selecting **Customer use** and accepting the terms. Spell out the sequence: read what getting access changes, go to https://portal.anthropic.com, open **Enterprise Frontier Safeguards** under **Programs**, and click the setup button shown there, for example **Finish setup**. State whether each organization is for internal use or customer use, confirm the program requirements, and accept the terms.

**Line 4.** Delete it. Cloud resources for requests through a vendor should not be added in the Claude Console. Ask the vendor how to set up the bucket and key; connecting them and enabling EFS in the product is the vendor's job.